After editing proxy settings for a bakery chain's ordering assistant, a developer cannot tell which paths belong to the host and which belong to the container. Her goal is to let Claude call the chain's orders MCP server.

In the Docker Compose install of MCP tunnels on Claude Platform (research preview), the host file is `config/mcp-proxy.yaml`. The compose file mounts it read-only into the `mcp-proxy` container at `/etc/mcp-gateway/config.yaml`, and it mounts `./data` read-only at `/data`. That second mount explains why the TLS paths begin with `/data`:

```bash
cat > config/mcp-proxy.yaml <<EOF
listen_addr: ":8080"
log_level: info
shutdown_timeout: 30s
tunnel_domain: ${TUNNEL_DOMAIN}
tls:
  cert_file: /data/tls.crt
  key_file: /data/tls.key
routes:
  echo: http://hello-mcp:9000
EOF
```

This is the programmatic-access version. The reference config for the manual flow is the same except that it has no `shutdown_timeout: 30s` line. Replace the `echo` route with the orders server, or add it alongside.